**Q: Is there a Claude command in Anthropic's financial-services repo for modelling whether an acquisition adds to or cuts earnings?**

Yes. The Investment Banking plugin in Anthropic's GitHub repository anthropics/financial-services includes the `/merger-model` command, which builds an accretion/dilution merger model for M&A analysis. Accretion/dilution analysis asks whether a deal raises (accretes) or lowers (dilutes) the buyer's earnings per share. The command's own description reads "Build an accretion/dilution merger model", and the plugin's README lists it as `/merger-model [deal]` with the summary "Accretion/dilution M&A analysis". Its definition lives in the file plugins/vertical-plugins/investment-banking/commands/merger-model.md.

**Q: I just installed the Investment Banking plugin and I'm new to slash commands. What am I supposed to type after `/merger-model`? I assumed the company being bought goes first.**

The order is the other way round: the buying company comes first. In the Investment Banking plugin from anthropics/financial-services, the `/merger-model` command declares this argument hint in its front matter:

```
argument-hint: "[acquirer] acquiring [target]"
```

The acquirer is the company making the purchase, and the target is the company being bought. You replace each bracketed placeholder with a company name and keep the word "acquiring" between them. With placeholder names, a deal in which Company A buys Company B would be entered like this:

```
/merger-model Company A acquiring Company B
```

**Q: My understanding is that `/merger-model` is a thin wrapper that hands off to a skill. Correct?**

That is right. The `/merger-model` command file in the anthropics/financial-services Investment Banking plugin is only a few lines long, and its main instruction to Claude is this sentence: "Load the `merger-model` skill and build a merger consequences analysis." The command and the skill share the name `merger-model`, but they are separate things. The command is what a user types, and the skill is what Claude is told to load in response. The requested output, a merger consequences analysis, is the accretion/dilution merger model named in the command's description.

**Q: `/merger-model` with no companies named. Does Claude guess a deal?**

No, its instruction is to ask. The `/merger-model` command in the Investment Banking plugin (GitHub repository anthropics/financial-services) covers both cases in two sentences: "If acquirer and target are provided, use them. Otherwise ask the user for deal details." When you supply the buyer (acquirer) and the company being bought (target), Claude is told to work with those names for the accretion/dilution merger model. When they are missing, as happens if you run the bare command, Claude is directed to come back to you with a request for the details of the deal.